**How does the self-hosted Stop hook know a commit is unpushed when some of our checkouts have no `origin/*` refs?**

It uses either of two reference points. The reference `Stop` hook script for Claude Code self-hosted environments (public beta on Team and Enterprise plans) counts commits on HEAD that aren't reachable from `FETCH_HEAD` or from an `origin` remote-tracking ref. In this line, `$d` is the project directory and `$base` is either `FETCH_HEAD` or empty:

```sh
git -C "$d" rev-list HEAD --not $base --remotes=origin --count
```

The same count works for init+fetch checkouts, where only `FETCH_HEAD` exists, for clone-based checkouts, which have `origin/*`, and for a detached HEAD. When neither `FETCH_HEAD` nor any `origin` ref exists, the script stays silent so that a read-only turn doesn't produce a false prompt to push.